Because deliveries of OpenTelemetry spans from Claude Platform on AWS may come from different IP addresses over time, a list of permitted sender addresses isn't a suitable way to decide which traffic a collector accepts. The endpoint needs proof that doesn't depend on where the request originated. On that platform, authenticate span deliveries with a request header and not with an IP allowlist.